**Where did the "Publish to org" option go? I want to make a skill available to my whole company in Claude.**

That button can be missing for two reasons on Team and Enterprise plans. Your organization's Publishing setting may be turned off, since members can publish skills to the organization only if an owner has turned publishing on. Or the skill may not be one you created: skills shared with you, Anthropic's built-in skills, and skills you installed from your organization's library can't be published.

Work out which case you're in by asking whether you made the skill. If it is your own skill and "Publish to org" still doesn't show, check with your organization owner.